A lead deleted through Claude in the Supersei sales CRM goes to a recycle bin, and deleting takes two steps. Changes also leave a record, since each one shows up on the lead timeline carrying the user's name. The Claude marketplace listing makes these claims among the safety features it describes for the Supersei CRM connector.